**`ant auth status` and the Anthropic Terraform provider examples**

`ant auth status` is the command that shows the organization ID needed by the examples in anthropics/terraform-provider-anthropic. The user copies that ID into the environment variable `TF_VAR_organization_id` before running `terraform init` and `terraform apply` in an example's directory:

```bash
export TF_VAR_organization_id="<organization ID>" # `ant auth status` shows it
```

The `bedrock` example does not use `organization_id` and takes AWS variables instead.